Claude already reaches a coffee roaster's batch-log MCP server from claude.ai. Now an engineer wants a second deployment of the connecting software and is about to ask the Owner to start from scratch.

A new tunnel isn't needed, because a Claude Enterprise MCP tunnel can have more than one install. The path depends on what the engineer is adding.

For another install, the Owner skips **Create tunnel** and opens the existing tunnel's page. There, under **Connect tokens**, the Owner creates a new connect token and names it for this install. The engineer uses the same tunnel ID and domain. Any tunnel client that connects with the token can receive any request for the tunnel.

For only one more host beside a running Docker Compose install, the full setup doesn't apply. The engineer follows the "add a host" procedure, which copies the first host's files.